**Hyphens for the beta, an underscore for the edit**

Having the Claude API compact a TypeScript tool runner conversation on its own requires two similar-looking identifiers in different places. One enables the beta, and the other names the edit. The threshold formerly given as `contextTokenThreshold` becomes the trigger's `value`, with 50,000 tokens as the minimum. These options for `client.beta.messages.toolRunner` compact at 80,000 tokens:

```typescript
betas: ["compact-2026-01-12"],
context_management: {
  edits: [{ type: "compact_20260112", trigger: { type: "input_tokens", value: 80_000 } }]
}
```

The beta is `compact-2026-01-12`; the edit type is `compact_20260112`.